# Decision guide: which route lets your organization call a Covered Model?

Anthropic designates seven Claude models as Covered Models: Claude Fable 5.2, Claude Fable 5.1, Claude Fable 5, Claude Mythos 5.2, Claude Mythos 5.1, Claude Mythos 5, and Claude Opus 5.6. They require 30-day data retention unless your organization qualifies to use them with zero data retention (ZDR). Find your organization's arrangement below.

**You have standard data retention on the Claude API.** The 30-day requirement is already satisfied, so no retention setting has to change.

**You have a legacy zero data retention (Legacy ZDR) arrangement and can accept retention.** Enable 30-day retention for the workspace that will call the model.

**You qualify for Enterprise Frontier Safeguards (EFS).** Setting up EFS lets you use Covered Models under EFS ZDR, an arrangement that is in beta. Keep protected health information (PHI) out of any workspace that uses EFS.

**You have Legacy ZDR and want to stay under it.** The answer turns on the model:

| Model | Rule under Legacy ZDR |
|---|---|
| Claude Fable 5.2, 5.1, 5 | Unavailable unless Anthropic expressly authorizes use |
| Claude Mythos 5.2, 5.1, 5 | Unavailable unless Anthropic expressly authorizes use |
| Claude Opus 5.6 | Depends on whether your organization is eligible |

Eligibility for Claude Opus 5.6 has to be checked, because not every Legacy ZDR organization has it.

An existing Legacy ZDR organization can also apply for a data retention exemption. The exemption is for using supported Covered Models under Legacy ZDR for internal use, and the application spans the Claude API, Claude Platform on AWS, and Claude Models on Google Cloud (Anthropic managed).